A robotics startup wants an agent that reads the week's posts on a technical topic and summarizes them. The engineer setting it up knows which model she wants, but she is unsure where to write the model choice and where the setting for effort belongs. Her first guess is a separate top-level line for each.

The Field monitor quickstart for Claude Managed Agents, a template that produces a weekly what-changed brief, keeps both values together. In the YAML frontmatter of its markdown agent definition, `model` is an object, with the model identifier and the effort level nested beneath it:

```yaml
model:
  id: claude-opus-5-6
  effort: low
```

The `id` key names the model, here `claude-opus-5-6`, and `effort` is set to `low`. To follow the template's shape, she indents both keys under `model:` in her own agent's frontmatter.